When a hosted Model Context Protocol (MCP) server answers Claude Code with `404 Not Found`, the path in the configured URL is the thing to check. Run `claude mcp get <name>` to print the whole URL, and hold its path against the endpoint path the server documents. Then run `claude mcp remove <name>` and re-add the server using the right URL. The lookup is needed because the error shown on selecting the server in `/mcp` names the origin with no path: `MCP endpoint not found at <origin>. Check the URL in your MCP config.`